To save a sign-in step, the creator of a subtitle-timing agent at a film distributor halts it with the shared server API key. He fixes the bug, then tries to resume the agent under his own account, which isn't an administrator's, and finds that he can't.

On a self-hosted Claude Managed Agents server, the server API key counts as an administrator. His pause was therefore an administrator's pause, and with the built-in roles only an administrator can lift a pause that an administrator set. He needs an administrator to unpause the agent, or the server API key again.

Pausing with his own single sign-on token as the agent's creator would have made it a non-administrator's pause. Even then ownership can move: if an administrator pauses an agent that a non-administrator already paused, the pause becomes the administrator's.